An engineer at a regional newsroom connects Claude, through Amazon Bedrock, to an internal bot for editors. An editor asks it to summarize this morning's headlines, and the bot has nothing current to offer. The engineer first suspects a bad prompt.

The prompt is not the cause. By default, Claude only has access to the information it was trained on, so it cannot provide current information such as recent news or today's weather. Tool use addresses this limitation: a tool connects Claude to an external data source. The engineer includes instructions on how to get the latest headlines with the editor's question. Claude then requests that data, the newsroom's server runs code to fetch it and sends it back, and Claude writes its summary from the fresh material.